**Q: I assume the Chamelio connector talks to Chamelio's AI agent through a single tool. Is that the whole story?**

No, there are three. The Chamelio connector's tools for working with the Chamelio agent are `ask_chamelio_agent`, `follow_up_with_chamelio_agent` and `respond_to_agent_approval`. The Chamelio agent is Chamelio's AI legal agent, and the connector lets Claude hand it complex questions, including multi-contract questions and comparisons. These three tools are part of a set of 17, and each runs as the signed-in Chamelio user. Although one tool name includes the word "approval," Chamelio's marketplace listing states that the connector never approves, signs, edits or deletes contracts.